Two Python services power a travel agency's itinerary builder: one drafts day plans with Claude and the other rewrites them for brochures. The lead developer wants both on the Claude interface revision dated October 21, 2026, and needs a minimum library release to write into the project plan.

That number is 2.0.0. Every Claude API request uses an API version, and version 2.0.0 of the Anthropic Python SDK (the `anthropic` package) is the first release to use API version `2026-10-21`. The SDK's requests use the API version that was current when its major version was released, so a service that stays on an earlier major version does not use `2026-10-21`.

Each service needs the major upgrade, following the guide "Migrating to API version 2026-10-21". Running this in both environments verifies the result:

```python
import anthropic

print(anthropic.__version__)
```